The HIPAA status of Claude Managed Agents (beta) is "Not eligible". It covers all Managed Agents sub-features, so permission policies, which control the tool calls an agent can run, fall under it too. Three endpoints are affected: `/v1/agents`, `/v1/sessions` and `/v1/environments`. The exception for self-hosted Managed Agents under Legacy ZDR concerns zero data retention, and the HIPAA status comes with no such exception.